Editing the ID and domain in an old values file works for many replacement MCP tunnels in Claude Enterprise, but not for one that succeeds a compromised tunnel bannered "This is a beta tunnel." For that tunnel, the Helm install has to start from a fresh `values.yaml`. The cause is a difference between chart versions: values and images belonging to the research preview's chart 2 are refused by chart 3 of the MCP tunnel Helm chart.